**Why a large cached prompt can cost more against a gateway spend cap**

A request with few fresh input tokens can still be metered at a higher price if it reads or writes a lot of cache. On a Claude apps gateway server running Claude Code v2.1.293 or later, cache reads and cache writes are added to input tokens when the meter checks prompt size for Claude Haiku 5.5. If that total passes the model's token threshold, the entire request gets the higher list rate, unless a matching `pricing.overrides` row supplies different rates. This is Haiku 5.5's long-prompt rate.